**Q: If a clause matches our playbook, the claude-for-legal vendor review just passes it no matter which law governs the contract, right?**

That's mistaken. The vendor-agreement-review skill in Anthropic's claude-for-legal repository includes a jurisdiction delta check, because a playbook applies one governing-law preference globally while enforceability varies materially. Before accepting playbook positions at face value, Claude is told to compare the contract's actual governing law with the skill's list of top divergences. When a playbook position conflicts with enforceability under that law, it flags the problem using this template:

> "Your playbook prefers [X], but this contract is governed by [Y] law where [X] is [unenforceable / restricted / subject to statutory override]. `[jurisdiction — verify]`"

The closing tag marks the point as one that needs verification.